**Q: If an MCP server is on npm with tons of downloads, or in a curated catalog, somebody has vetted it, haven't they?**

That assumption is mistaken. Being listed on a registry says nothing about whether a Model Context Protocol server is endorsed. npm, PyPI, NuGet, Docker Hub and ghcr.io will host nearly anything that gets published. A high download count or a trustworthy-sounding name doesn't guarantee that the package is safe, and it doesn't guarantee that it is up to date either. Curated MCP catalogs are better than nothing, but they describe their own review as best-effort. Curation lowers the risk without making the catalog accountable for what you run, so you still need to check the publisher, the exact package name and the version yourself before installing.